**I already saved my EFS workspace with only a Sealed Safety Data bucket. Too late to point Transcripts at that same bucket?**

On Claude Platform, it isn't too late. Enterprise Frontier Safeguards (EFS, a beta feature) lets you select the bucket under **Sealed Safety Data storage** for **Safety Case and Transcript storage** as well, either when you first save or later.

The condition depends on your bucket type. An Amazon S3 bucket must be one that can receive Transcripts and Safety Cases. For Google Cloud Storage, the Data retention page has to show that setting. Transcripts are readable by your team, so plan who can read the bucket before you select it.